While writing a thin HTTP wrapper for a fintech startup's tooling, Dele has to decide which request headers his role-changing function should expose, and whether callers must always fill them in. He would rather not guess at their types.

The function calls the Claude API's Update Service Account Workspace Member endpoint in the beta organization API. It lists two header parameters, and both are optional. `anthropic-version` is a string, and `anthropic-beta` is an array of `AnthropicBeta` values. A version header looks like this in curl:

```bash
-H 'anthropic-version: 2026-10-21'
```

Dele models the first as an optional string and the second as an optional list. Authentication is a separate matter and is not optional: the request to `POST /v1/organizations/workspaces/{workspace_id}/service_accounts/{service_account_id}` needs an OAuth access token with the `org:admin` scope, and Admin API keys are not accepted.